**`git clone` from Claude Code on macOS fails with `Operation not permitted`. The target is a new folder in my project. Why?**

If the command runs in Claude Code's sandbox, `sandbox.allowNewRepositories` is the setting to check. While it is `false`, which is the default, a sandboxed `git clone` into a new folder in your working directory can fail on macOS with exactly that error.

To allow it, add this to user or managed settings (Claude Code v2.1.346 or later):

```json
{
  "sandbox": {
    "enabled": true,
    "allowNewRepositories": true
  }
}
```

The clone can then go into a new folder up to two levels deep, such as `lib` or `vendor/lib`. A dot-prefixed path like `.build/lib` stays blocked. The trade-off is a weaker sandbox.